Priya runs platform operations for a logistics company. Her team has just put Claude Code cloud sessions on its own Kubernetes cluster, and her alerting file is still empty. She wants a first set of warnings without designing each query herself.

Claude Code self-hosted environments, in public beta on Team and Enterprise plans, come with sample Prometheus alert rules for both processes she runs. The group `claude-code-self-hosted-runner` covers the runner, which executes sessions on her hosts. It watches stale polls, poll errors, mixed versions, init errors and SessionStart hook errors. The group `claude-code-self-hosted-orchestrator` covers the optional autoscaling orchestrator, which starts runners as sessions queue. It watches disconnection, stale polls, poll errors, blocked sessions and failing spawn hooks.

Priya loads both groups into Prometheus and treats them as a starting point. The thresholds need tuning for her fleet size and SLOs.